**Q: I switched on Omit resource parameter for a managed MCP server. How can I tell whether a laptop has really picked it up?**

Use a device where the server isn't connected yet. In Claude Desktop, go to **Plugins** and click **Add** next to the server under **From your organization**. When sign-in opens in the system browser, find the `opening authorize URL` line of `main.log` in the logs directory. It should record:

```
resourceParameter: 'not sent: oauth.omitResource is true for this server'
```

A different value, or no `resourceParameter` at all, means the device isn't applying the setting. Restart Claude Desktop so that it picks up the configuration update, and compare its version with the release that the configuration changelog lists for `omitResource`.